Installing a command-line tool and authenticating it are the steps that come before using one free code review plugin in Claude Code. The tool is the CodeRabbit CLI, and the plugin that requires it is CodeRabbit, listed in the Claude marketplace. Its listing says that using the plugin costs nothing and that any Git repository is a supported place to run it.